**Q: My MCP server finds `./data` fine when I run it in a terminal, but not when Claude Desktop starts it. Why the difference?**

The working directory differs. When you test a server from the command line, it is wherever you ran the command. When an MCP client launches a stdio server from its config, it may be undefined (such as `/` on macOS), because the client could have been started from anywhere.

Always use absolute paths in your configuration and `.env` files. In `claude_desktop_config.json`, replace `./data` like this:

```json
{
  "mcpServers": {
    "filesystem": {
      "command": "npx",
      "args": [
        "-y",
        "@modelcontextprotocol/server-filesystem@2.4.1",
        "/Users/username/data"
      ]
    }
  }
}
```

The same principle applies to any stdio-based MCP client.